Without a link in the conversation, Claude's web fetch tool has nothing it may retrieve, because it only fetches URLs that appeared earlier in the context. A user asking for the anthropics/anthropic-sdk-python repository's README by name creates exactly this gap. When `claude-opus-5-6` has a search tool as well, it finds the document first and fetches the search result next. Enabling the web search tool alongside web fetch is the setup for such requests.